A web browser pointed at claude.ai is the place to claim plan-included Claude API credits, whichever app was used to buy the subscription. For example, someone who bought a Max plan on Android opens claude.ai in a browser and links a Claude Console organization from there. This holds because eligible plans (Max, Ultra, and Team) purchased through Claude for iOS or Claude for Android qualify for the monthly credits.